**I'm new to our Claude Code dashboards. There's an "active time" number, and my manager asked whether it means time the developer spent or time Claude spent working. Which is it?**

Both, and the `type` attribute tells them apart. Claude Code's OpenTelemetry metric `claude_code.active_time.total` tracks time while a user types a prompt in the terminal, plus time spent on CLI processing in the main conversation, such as running tools and generating AI responses.

Data points with `type` set to `"user"` cover keyboard interactions. Those with `type` set to `"cli"` cover tool execution and AI responses. To show your manager the two separately, split the chart on `type` instead of summing the metric.